**Shortlisting Claude models for a latency test, and the plan has a "thinking off" arm for each. Anything to verify first?**

Verify that each arm can run at all. Claude models differ here: some accept a setting that turns thinking off, or one that turns off up-front thinking, and others reject it. Where a model accepts the setting, it may do so only at some effort levels, so what you need to confirm is the pair of model and effort level. Look up current thinking support for every candidate before building the test on the Claude API, and drop the arms that the model rejects. For the arms that remain, track quality and output tokens too: thinking off can cost a large share of quality, and some models move reasoning into the visible reply.